# Four Mistaken Beliefs About Speeding Up Claude Agents

**"Text between tool calls is wasted if nobody reads it."**
Unread commentary is a fair target. Where no person sees what a Claude API agent writes between its tool calls, telling it to skip that text is a latency candidate. It remains a candidate until tested, because commentary can help the model stay on track through a long task, and removing it can lower quality.

**"Any replay of old conversations can test shorter replies."**
In a multi-turn agent, a trimmed reply alters what the user sees, and that can alter what happens next. A travel agent that omits a layover detail may draw a follow-up question that the longer reply would have prevented. An eval, meaning a scored set of test tasks, captures this only when its user turns respond to the replies the agent actually gives.

**"Swapping to a leaner format halfway through a chat only saves tokens."**
With structured outputs, the Claude API feature that enforces a schema on replies, changing the format mid-conversation invalidates the prompt cache, which holds the already processed prefix of the conversation. The switch therefore has a price of its own.

**"Fast mode is a smaller model underneath."**
Fast mode, requested through the `speed` field, runs the same model. What is spent for the speed is dollars, and capability stays as it was. Among the tradeoff levers, which also include effort and model choice, this property places fast mode first.